Saving state only after a green build seems tidy, and that is how a moving company's engineer first wrote the pipeline for its quote-follow-up agents. With `ant apply` (CLI 1.30.0 or later), which syncs Claude API resources from files, that habit causes trouble.

A run that breaks midway still notes everything it created in `claude-lock.json`, the lockfile of resource IDs. The job must get that file onto the default branch whether the apply passed or failed. In GitHub Actions, the commit step carries this condition:

```yaml
- name: Commit the lockfile
  if: always()
```

Losing the lockfile has one of two results. The next run creates the new resources a second time, scheduled deployments among them. If the earlier run also updated an existing resource, the next run refuses to apply instead.